A home-cleaning marketplace runs several AWS accounts across regions, and its engineer isn't sure the bucket landed where she told the Claude Console it would. **Test setup** reports "Anthropic could not assume the verify role".

This is Enterprise Frontier Safeguards (EFS, in beta) customer-owned storage on Claude Platform. If the roles don't have fixed names like `anthropic-efs-ingest`, or the bucket has passed the test before, begin with these checks:

- The AWS setup completed using the file or values from the **Connect storage** dialog.
- The AWS account ID and region entered match the deployment. Changing either means deleting the storage destination and connecting a new one.
- The setup file came from the dialog. A copy from elsewhere can create roles with names the test can't find. If so, delete the storage destination, connect a new one with a new bucket name, and use the dialog's file.